**Do I need to poll or re-fetch to get the category of a Claude API refusal? It came back `null`, so I figured it's computed later.**

Nothing arrives later. When a Claude API refusal (`stop_reason: "refusal"`) maps to no named category, `category` and `explanation` inside `stop_details` are both `null`, and `null` is the final value, not a placeholder. The relevant fields look like this:

```json
{
  "stop_reason": "refusal",
  "stop_details": { "category": null, "explanation": null }
}
```

Treat this as a refusal on the strength of `stop_reason`. The two fields also have different audiences. `category` is meant for your code, which should accept values it doesn't recognize as well as `null`. `explanation` is display text, so show it when present and never parse it.